`BLAW__docket_get_docket_cost` and `BLAW__docket_get_pleading_cost` are the two cost tools in the Bloomberg Law plugin for Claude. The same plugin also has an outcome prediction tool, `BLAW__docket_get_outcome_prediction`. All three are listed among the plugin's 17 tools in the Claude marketplace, where it is described as connecting Claude to Bloomberg Law MCP for access to federal and state court dockets.